A group of Kubernetes workloads whose JWT subjects share a common beginning can be covered by one federation rule for Claude API access. Write the shared part and end it with `*`, as in `system:serviceaccount:prod:*`. Leave the asterisk off and the comparison is exact: `system:serviceaccount:prod:worker` matches that single subject and nothing longer. Both forms go in the same Workload Identity Federation matcher, `subject_prefix`, where the trailing `*` is what switches an exact match to a prefix match.